**Keeping bytes scanned down in BigQuery**

BigQuery billing is per byte scanned, which is the reason to avoid `SELECT *`. Scanned bytes drop when a query filters on partition columns (usually date), so such a filter should always be present, and a dry run previews what a large query will cost before it executes. Within partitions, frequently filtered columns should be clustered. Large-scale cardinality estimates can use `APPROX_COUNT_DISTINCT()`, and parameterized scripts use `DECLARE` and `SET`. These tips belong to sql-queries, a Data Analyst plugin skill in Anthropic's knowledge-work-plugins repository.